**If I set a credential in code, will a profile on the machine override it in the Anthropic Rust SDK?**

It won't. Setting a credential on the builder makes the Anthropic Rust SDK skip its credential search. That search is how `build` would otherwise find the profile named by `ANTHROPIC_PROFILE`, a workload identity configured through environment variables, or the active profile where `ant auth login` saves a login by default. None of the three is picked up by the search once the builder has its own credential.

The search is a fallback for when you supply nothing else, and it also requires `ANTHROPIC_API_KEY` and `ANTHROPIC_AUTH_TOKEN` to be unset.